A meditation app's developer pastes her personal Claude API key's ID into a usage query and gets nothing back, although the key serves requests daily.

She chose the wrong one of two similar filters in the beta Usage and Cost Analytics API. An actor is whoever a request is attributed to, and the filters ask different things:

- `api_key_ids[]=apikey_...` matches each request that the key authenticated, regardless of who gets the attribution.
- `actor_ids[]=apikey_...` matches only requests attributed to the key itself.

A personal key acts as its linked user, so the user is the actor and `actor_ids[]` with the key's ID finds none of those requests. Workspace keys (legacy) are the ones that appear as their own actor. For her Claude Console organization, the Python SDK call is:

```python
client = anthropic.Anthropic()

rows = client.beta.organization.analytics.usage.list(
    starting_at="2026-09-01T00:00:00Z",
    ending_at="2026-09-08T00:00:00Z",
    api_key_ids=["apikey_01Rj2N8SVvo6BePZj99NhmiT"],
)
```